A Team or Enterprise organization with no identity provider and no single sign-on (SSO) can still authorize a Claude connector centrally. Claude itself tells the connector which user is signed in, using an issuer URL that belongs only to that organization, and the connector matches each person by email address. The option that works this way is Claude-issued auth, a beta part of Enterprise-managed auth.